**Practice problems: configuring programmatic tool calling with the Python SDK**

Programmatic tool calling on the Claude API lets Claude's code call your tools from inside a code execution container.

**Problem 1.** A request defines a custom `query_database` tool. What must `tools` contain for programmatic calls?

*Answer.* It must hold both the code execution tool (version `code_execution_20260120` or later) and the custom tool with `allowed_callers` set:

```python
response = client.messages.create(
    model="claude-opus-5-6",
    max_tokens=4096,
    messages=[{"role": "user", "content": "Total the Central region's revenue"}],
    tools=[
        {"type": "code_execution_20260120", "name": "code_execution"},
        {
            "name": "query_database",
            "description": "Execute a SQL query against the sales database.",
            "input_schema": {
                "type": "object",
                "properties": {"sql": {"type": "string"}},
                "required": ["sql"],
            },
            "allowed_callers": ["code_execution_20260120"],
        },
    ],
)
```

**Problem 2.** A teammate proposes Claude Haiku 4.5 because it accepts `code_execution_20260120`. Will the tool be callable from code?

*Answer.* No. Claude Haiku 4.5 accepts that tool version and later ones but lacks support for programmatic tool calling. The Haiku model that supports it is claude-haiku-5-5.

**Problem 3.** Which other model IDs are valid choices?

*Answer.* The Opus models are claude-opus-4-5-20251101, claude-opus-4-6, claude-opus-4-7, claude-opus-4-8, claude-opus-5, claude-opus-5-5 and claude-opus-5-6. The Sonnet models are claude-sonnet-4-6, claude-sonnet-5, claude-sonnet-5-5 and claude-sonnet-5-6. The Fable models are claude-fable-5, claude-fable-5-1 and claude-fable-5-2. The Mythos models are claude-mythos-preview, claude-mythos-5, claude-mythos-5-1 and claude-mythos-5-2.

**Problem 4.** A configuration file supplies the model name. How can the application confirm support before it sends the request?

*Answer.* It can look the model up in the Models API and read `capabilities.code_execution.supported`, the value that indicates whether the model supports programmatic tool calling.